The morning after a Claude Code update, Chidi notices in the proxy logs that several developer machines contacted `raw.githubusercontent.com` at launch, though no one asked for anything from GitHub. The nightly automation jobs made no such request.

That host serves the changelog feed behind Claude Code's `/release-notes` command. In interactive sessions, Claude Code also fetches the feed in the background at startup when its cached changelog doesn't yet cover the running version. The first start after an update is such a case, which matches what Chidi saw.

Non-interactive sessions and cloud sessions never fetch it, so his unattended jobs stay silent. For the developers' machines, he adds `raw.githubusercontent.com` to the proxy configuration and firewall rules so that `/release-notes` can get its feed.